**Checklist: importing existing secrets into a Claude Tag Bundle**

Run through these steps before a bulk import of `bearer` and `basic` credentials with the Claude Tag API (beta; Claude Enterprise organizations only). Each credential is added with `POST /credentials` under `https://api.anthropic.com/v1/organizations/claude_tag/bundles/{bundle_id}`.

1. **Count the room left.** Additions work until the Bundle holds 100 credentials, and that figure includes the ones people added. Past that point, an add returns `400` with `credential_limit_exceeded`.
2. **Trim names.** `display_name` allows 255 characters.
3. **Check hosts.** `allowed_hosts`, the hosts that get the credential, needs at least 1 entry and takes at most 100.
4. **Check paths.** `path_prefixes` is far smaller: 8 entries at most, each no longer than 128 bytes. A source record with a dozen paths won't fit in one credential as written.
5. **Measure `bearer` headers.** `headers` holds 1–16 entries. A header's `name` can be 128 bytes and its `value` 8,192 bytes.
6. **Measure `basic` logins.** `username` must be 1–512 bytes, so an empty one fails. `password` can reach 8,192 bytes.
7. **Log failures by status.** A request that breaks a per-field limit, including every limit in steps 2–6, returns `400` without an error code. The same holds for the limits on `key`, `private_key`, `jwt_lifetime_seconds`, `token_endpoint`, `issuer`, `audience`, `subject` and `scope`. An importer that keys its handling on error codes needs a branch for a `400` that has none.

If the API refuses any field in an add request, it stores nothing, so fix the record and send it again.